**Where do Agent Skills go in a Go request?**

*I've been hunting through the `Tools` union in the Anthropic Go SDK for a skills option and can't find where to put them. Am I looking in the wrong place?*

Yes, Agent Skills are loaded through the `Container` field. Build a `[]anthropic.SkillParams`, put it in the `Skills` field of `anthropic.ContainerParams`, and pass that through the `OfContainers` variant of the container union:

```go
skills := []anthropic.SkillParams{
    {Type: anthropic.SkillParamsTypeAnthropic, SkillID: "pptx", Version: anthropic.String("latest")},
}

// In anthropic.MessageNewParams:
Container: anthropic.MessageCreateParamsContainerUnion{
    OfContainers: &anthropic.ContainerParams{Skills: skills},
},
```

This is non-beta and works on `client.Messages.New`. `Tools` still has a job in the request, since skills need a code execution tool such as `anthropic.CodeExecutionTool20260521Param`.